**No follow-up text is needed to resume**

There's no need to write a "please continue" message when a response pauses on a Claude message thread (beta). The SDK thread helper resumes the response if you invoke its send method and give it nothing new. This applies to responses that stopped with `pause_turn`. The call is `send()` with no messages; Ruby developers use `send_message()`, and Go and C# developers use `Send()`.